The mystery entry is already revoked, so a developer at a bicycle courier cooperative marks the matter closed. It concerned a certificate authority (CA) under **Certificates** on the page of a Claude Enterprise MCP tunnel, and nobody could say where it came from.

Revocation by the Owner doesn't end it. Whenever no one can account for a CA listed there, also follow the procedure for responding to a compromised tunnel.

An exception covers loss. If an install lost its CA, one entry for that CA counts as accounted for, so a leftover from a vanished `data/` directory need not be treated as unexplained. The exception lapses if the lost CA's key could be exposed.

For a research preview tunnel (**Beta** badge, **Beta token**, or no **Connect tokens** section), these instructions hold only on release 3.0.0 or later.